**Reducing errors on complex Claude Agent SDK tasks**

Complex tasks go better when an agent thinks through the steps before acting. A plan written in advance cuts down on mistakes, gives people something to review, and helps with coordination. It keeps being useful later too, because the agent has a guiding line to follow while it executes. The Claude Agent SDK provides this planning phase, during which no files are modified and no commands are run, through plan mode, set with `permission_mode="plan"`.